**Domains and targets under a Claude Tag bundle (Anthropic TypeScript SDK, beta)**

Claude Tag bundles are organization-level resources that the Anthropic TypeScript SDK exposes in beta at `client.beta.organization.claudeTag.bundles`. Domains and targets are two of the collections nested beneath a bundle, and each has its own namespace.

The first, `client.beta.organization.claudeTag.bundles.domains`, offers five operations: `create`, `retrieve`, `update`, `list` and `delete`. The second, `client.beta.organization.claudeTag.bundles.targets`, offers four: `create`, `retrieve`, `list` and `delete`. The single difference between the two method sets is `update`, which exists for domains and is absent for targets.

That extra domain method is written `client.beta.organization.claudeTag.bundles.domains.update(domainID, { ...params })`. Its HTTP verb is POST, its path is /v1/organizations/claude_tag/bundles/{bundle_id}/domains/{domain_id}, and its result type is `BetaClaudeTagBundleDomain`.

Both namespaces follow one rule for the first positional argument. A method that works on the collection as a whole begins with the bundle's identifier, and a method that works on one member begins with that member's identifier:

| Kind of method | Methods | First argument |
|---|---|---|
| Collection | `create`, `list` | `bundleID` |
| One domain | `retrieve`, `update`, `delete` | `domainID` |
| One target | `retrieve`, `delete` | `targetID` |

The URL can mislead a reader on this point. The paths for single items contain {bundle_id} ahead of {domain_id} or {target_id}, yet the matching methods do not open with `bundleID`. Their signature is the item's identifier followed by the `{ ...params }` object.